**Q: I facilitate an MCP interest group, and a colleague told me we're late on our quarterly report. I assumed every group had to file one. Are we behind?**

You are not behind. In the Model Context Protocol (MCP) project, the quarterly update is a duty of working groups, the groups that build concrete solutions and make binding decisions within their scope. Interest groups, which identify and discuss problems and produce non-binding output, have no reporting requirement. Your group does have two records that it should keep current: its charter and its member list. Member lists live in the access repository at https://github.com/modelcontextprotocol/access, which drives GitHub team membership and Discord roles. If the charter itself needs a change, a Facilitator can propose it, and Core Maintainers approve it.